**Q: When I type `opus` or `sonnet` in Claude Code, can I decide which exact model I get? And does that also change what my session opens with?**

Yes to the first part. Claude Code has one environment variable per model alias, the short name that stands in for a version:

- `fable`: `ANTHROPIC_DEFAULT_FABLE_MODEL`
- `opus`: `ANTHROPIC_DEFAULT_OPUS_MODEL`
- `sonnet`: `ANTHROPIC_DEFAULT_SONNET_MODEL`
- `haiku`: `ANTHROPIC_DEFAULT_HAIKU_MODEL`

Each value has to be a full model name, or the equivalent identifier for your API provider.

```bash
export ANTHROPIC_DEFAULT_OPUS_MODEL='claude-opus-4-8'
```

Choosing the starting model is a separate job. These four variables control what the aliases map to, while `ANTHROPIC_DEFAULT_MODEL` is the variable that picks the model your sessions start on.